A developer who works in both Rust and Python can easily mix up the install flags for the Anthropic-operated Claude API on Google Cloud. Each language switches the support on as an option of its `anthropic` package. Rust uses a hyphen, `cargo add anthropic --features google-cloud`, and gets a client from `anthropic::platforms::google_cloud::Client::from_env()?`. Python uses an underscore, `pip install -U "anthropic[google_cloud]"`, followed by `from anthropic import AnthropicGoogleCloud` and `AnthropicGoogleCloud()`. The resulting beta clients call Claude Models on Google Cloud (Anthropic managed).